An organization that wants outside help deploying Claude company-wide can browse a directory of 420 partners on claude.com. These firms are presented as certified experts and are tagged by tier, with labels including Global Premier, Preferred and Select. The directory is found on the Claude Marketplace's service partners page, under the heading "All partners".